`organization_id`, the path parameter of the Compliance API's Security posture endpoint (`GET /v1/compliance/organizations/{organization_id}/security_posture`), takes the `uuid` of a linked organization from List organizations. The endpoint returns 404 `not_found_error` when the value is not a UUID, matches no organization, or names one that was deleted. It returns the same 404 for the parent organization's own ID, for an organization under a different parent, and for an organization that a single-organization key does not cover.